**Q: What mental model does Anthropic use for how much data access a Slack analytics bot should have?**

A shared read replica of the governed warehouse. That is how Anthropic's data team summed up its general posture in an August 13, 2026 article on deploying Claude Tag, and the team says it tries to scope the agent's permissions accordingly. "Shared" follows from the design: Claude Tag queries as a service account with no per-user row-level security, so anyone in the channel can ask about what that account can read. "Governed" describes the boundary: at Anthropic the account reads the semantic layer's output tables and the curated marts that feed them, and it cannot read raw event streams, staging schemas, or personal sandboxes.